While tidying a logistics-dispatch agent, a developer sent an update that emptied its list of helpers, and the request came back with a 400 error. Earlier he had stopped the agent from inventing helpers of its own.

Claude Managed Agents (beta) rejects that combination. Under `subagents` or `workflows` in the `multiagent` block, turning off `inline_agents` (unsaved agents defined when work is handed out) requires at least one entry in that setting's `predefined_agents` list. For an update, the server checks the settings as they stand once the update is applied, so his earlier choice still counted. Keeping one entry makes it valid:

```json
"subagents": {
  "type": "enabled",
  "inline_agents": { "type": "disabled" },
  "predefined_agents": [{ "type": "self" }]
}
```

Here `self` lists the agent itself. These settings use the `multiagent_20261001` type, which Amazon Bedrock does not provide.